On Docker Compose, port 8400 is bound only to `127.0.0.1` in self-hosted Claude Managed Agents releases after 0.14.0. Clients on other machines therefore can't connect to that port directly. If you upgrade from 0.14.0 or earlier and need to serve remote clients, put a TLS proxy on the Docker host.